**Q: My workflow agents in Claude Code run a slow test suite. Won't they be treated as stalled while the tests grind away?**

Waiting on the tests won't count against them. The stall window in a dynamic workflow is how long Claude Code waits for output from an agent before it ends the attempt, after which the agent starts over from the same prompt. Two kinds of waiting are excluded from that window: time the agent spends waiting on its own tool calls, and time spent waiting for a usage limit to reset. An agent sitting on a long-running tool call therefore isn't using up its stall window.